**How to run Claude Science code on your own Mac or Windows PC**

These steps use the Claude desktop app. The separate Claude Science desktop app has closed, because Claude Science moved into Claude and is turned on there. Former users can add their earlier work at claude.ai/move-claude-science.

1. Select **Science** in the sidebar. When the sidebar has no such entry, go to **Settings > Capabilities**.
2. Under **Your computer**, turn on **Let Claude Science run code on this computer**.
3. If you see no switch, update the app. If the switch is grayed out or still absent, ask for an analysis in a Claude Science chat. A menu at the top shows **Cloud computer** or your computer's name; pick your computer there.
4. To give code access to a folder, select **+** in the message box, then **Add folder**.

By default, code on a Mac or Windows PC runs in a virtual machine, an isolated environment kept apart from your other software and from files you haven't added. Its starting limits are up to 4 processor cores and 4 GB of memory. A computer with more than 16 GB of memory gets up to 8 GB, except Intel Macs and Windows on Arm PCs, whose default is always 4 GB.

Choose folders with care. Code in the virtual machine can read, save and overwrite files in a folder you add, and saving requires desktop app version 19.9903.1 or later. After you allow deleting in that folder, code can also delete its files permanently.